**Checking a card's claimed MCP versions against the live server**

A live MCP connection reveals protocol versions in one of two ways: a legacy connection has its negotiated version, and a modern connection has the `supportedVersions` value from `server/discover`. The MCP Inspector web client (since 2.21.0) takes whichever of these applies and sets it against the versions that the server's Server Card, its published JSON description, claims to support. On the card, that claim is the `supportedProtocolVersions` field, and the Inspector's name for the check is the **Protocol versions** comparison in the **Server Card** section of **Connection Info**.